Raising the token limit, turning streaming on or picking another service tier is allowed when a refused Claude API request is retried with a fallback credit token (beta). The changeable fields are `max_tokens`, `stream`, `service_tier`, `metadata`, `stop_sequences` and `model`. Fast mode can't be introduced on the retry, and an existing `speed: "fast"` is removable, staying only where the fallback model offers fast mode. One field has to be taken out: `fallbacks`.